In the Claude Messages API (`POST /v1/messages`), `browser_toolset_20260801` is the `type` value of the browser toolset. A toolset is one entry in the request's `tools` array that declares a whole family, here the browser tool family. The entry carries no `name` field. Apart from `type`, it can take two optional fields: `cache_control` and `configs`, which holds overrides for individual members of the family. The smallest form of the entry is:

```json
[{"type": "browser_toolset_20260801"}]
```